In the back room of a community radio station sits a plain Linux box with no cloud metadata server and no SPIFFE. A volunteer wants to connect the station's playlist-history MCP server through it and searches for a command that will create the tunnel.

For MCP tunnels on Claude Platform (research preview), a host without an OIDC identity provider uses manual provisioning, meaning no programmatic access. That flow always starts from a tunnel created in the Claude Console, and its Docker Compose file has no `setup` service. The volunteer does the credential work herself:

1. Get the tunnel token from the Console.
2. Generate a CA and a server certificate, which requires `openssl` 1.1.1 or later on the host.
3. Register the CA in the Console.

Programmatic access remains the recommended option for hosts that can use it, because the setup component then handles these steps.